Before a board meeting, a retail chain's security chief needs to explain why speed of investigation matters, and wants a contrast between how long intruders usually linger and how fast a case can be worked. Anthropic's case study on eSentire offers that pairing. eSentire is a managed detection and response provider whose Atlas platform uses Claude to run agentic investigations, in which the AI agent decides what tools to call and what verdict to reach. According to the case study, these investigations averaged 6 minutes. The global industry median attacker dwell time, the period an attacker stays inside an environment, is 11 days. The first figure is an average investigation length at eSentire, and the second is an industry median.